**Q: I added a hosted MCP server and `claude mcp list` says `! Needs authentication`. Did I get the URL wrong, or is the server down?**

That status isn't a sign of an unreachable server. In Claude Code, `! Needs authentication` means the Model Context Protocol (MCP) server is reachable but wants credentials first. It needs one of two things: a browser sign-in, or a token passed with the `--header` flag.

A server that didn't respond at all would show `✘ Failed to connect` instead. Not every hosted server asks for credentials. The Claude Code documentation server at `https://code.claude.com/docs/mcp` requires no authentication and should show `✔ Connected` after you add it.